**Q: I saw "EFS" come up while reading about user profiles for the Claude API. What does it stand for, and is it something that I can pass along to the people using my product?**

EFS stands for Enterprise Frontier Safeguards, and you can offer it to your end customers, meaning the customers who use Claude through your product or platform. Offering it involves accepting the EFS terms. It comes up alongside user profiles because both concern end customers, whose requests arrive at the Claude API under your organization. User profiles let Anthropic tell each end customer's traffic apart from your own usage and from other customers' traffic, so a restriction or ban can apply to one profile.